**I want Meta+K to start dictation in the Claude Code CLI. Do I have to unbind Space myself so I don't end up with two triggers?**

No. The `voice:pushToTalk` action, which starts voice dictation, uses one key at a time. A custom key replaces the default `Space` binding instead of being added next to it. Put this in `~/.claude/keybindings.json`:

```json
{
  "bindings": [
    {
      "context": "Chat",
      "bindings": {
        "meta+k": "voice:pushToTalk",
        "space": null
      }
    }
  ]
}
```

The `"space": null` line only makes the intent obvious to a reader. Leave it out and Claude Code behaves identically: `meta+k` triggers dictation and `Space` no longer does.